**Plain text `tool_result` for a failed or empty search**

A custom search tool in the Claude API normally returns `search_result` blocks, which carry citable text. When the search fails or matches nothing, the tool should instead return a plain text block that describes the outcome, and it should not raise an error. Claude, on any model that supports search results, such as `claude-opus-5-6`, explains the empty result to the user, and the conversation carries on.

```json
{
  "type": "tool_result",
  "tool_use_id": "toolu_01A09q90qw90lq917835lq9",
  "content": [{ "type": "text", "text": "No results found." }]
}
```